More than 40 seconds passed while `claude-sonnet-4-6` summarized a creative writing conversation using traditional compaction in the Claude Cookbook's session memory recipe, and a user would have spent that time waiting. To avoid the delay in a conversational app built on the Claude API, have the summary (the session memory) ready in advance. When a hard limit arrives or the user asks to compact, the app replaces the history with the prepared summary and the chat carries on. The recipe, written in Python with the Anthropic SDK, names this technique instant compaction.